Storage of 1 TB per organization, rate limits 5x higher, and files that expire automatically: Anthropic named these three changes as new at general availability for one Claude Platform feature. That feature is the Files API, where developers keep the PDFs, spreadsheets, and other documents their agents read, and from which they download the files those agents create.